**Q: I already have an Admin API key for our Anthropic organization. That should be enough to manage service accounts through the Claude API, right?**

No. Admin API keys are not accepted on any of the service account endpoints in the Claude API's Organization group. Each of them requires an OAuth access token with the `org:admin` scope. You can get that token in one of two ways: from a workload identity federation (WIF) rule, or by logging in with this command:

```
ant auth login --scope org:admin
```

The requirement covers the calls under `/v1/organizations/service_accounts`, such as getting, updating or archiving a service account and changing its workspaces. It also covers the workspace-side calls under `/v1/organizations/workspaces/{workspace_id}/service_accounts`. Anthropic's guide "Manage WIF with the Admin API" has more on the federation route.